Client-executed tools are run by the developer's application, and both tools of the Claude Platform coding agent, bash and the text editor, belong to that category. As a result, the application decides which files can be reached and which commands are available. One precaution applies when the agent operates on untrusted code: the two tools should be paired with a constrained working directory and with a command allowlist, meaning a list of the commands that are permitted to run.